**No incremental parameters in a streamed strict call**

If your interface shows tool arguments as they stream from the Claude API, some requests give it nothing to display until the call is complete. For a strict tool, one whose definition sets `strict: true` to enforce its schema, the entire call is delivered at its end when the request has a JSON output format. The same holds when Inference hooks govern the request. Other requests may deliver one parameter at a time, so support both.